**Automatic edit approval stops working while planning**

Mei, a front-end developer, has a script that waves through edits to her stylesheets so that Claude Code never pauses on them. One morning she switches to plan mode to map out a redesign, and the script's approval seems to be ignored.

The script is a `PreToolUse` hook, a command that Claude Code runs before a tool executes. Plan mode is one of Claude Code's permission modes, and it limits hook approvals. If a `PreToolUse` hook from a settings file or a plugin's `hooks/hooks.json` returns `"allow"` for a file edit in plan mode, the edit gets the same prompt, block, or approval that it would get with no hook at all.

Mei can lift the limit in two ways: approve the plan, or switch to another permission mode. Even then, her hook's `"allow"` doesn't bypass deny rules from settings.